Who writes the initial wording of a prompt that sorts support tickets? Claude itself can. A developer building a ticket router may hand the first draft of the classification prompt to Claude instead of composing it from scratch. The tool for this is the metaprompt recipe, published in the Claude Cookbook as the notebook `misc/metaprompt.ipynb` in the `anthropics/claude-cookbooks` repository. How well the resulting prompt works is hard to know until it is deployed in a test production setting and evaluated.